**Which requests and sessions a stored key reaches**

Whoever starts a session in a Claude Code cloud environment, that session's requests can carry the API keys saved there as network secrets, because a secret belongs to the environment and applies to all of its sessions. The deciding factor for each request is the host: if a secret lists `api.example.com` and a command calls that host, the key is added after the request leaves the session's VM. Some destinations, including GitHub and the Anthropic API, are always excluded. Anthropic's agent proxy does this matching in Anthropic-hosted environments.